A florist chain's developer has used up the attempts she allowed herself. Each upload of the bouquet-pricing plugin came back with `registration_pending`, meaning stored files but unfinished skill registration with claude.ai. The build from two releases ago worked, and the shops would be happy to have it back.

The Claude Platform Plugins API offers that way out. Setting the plugin's `served_version_id` to the earlier version serves it again, and the server registers that version's skills once more.

She should weigh the price before sending the request. Setting `served_version_id` pins the plugin, and pinning cannot be undone. From then on, a corrected build is served only when someone chooses it by setting `served_version_id` to the new version. This fallback depends on having an earlier version that worked.